**We rotate keys often. Can we push changes to Claude Office add-in users without making everyone log out?**

For some details, yes, through a bootstrap endpoint, which delivers configuration per user. It can update the token or URL of an LLM gateway connection, and the API key of a Microsoft Foundry connection when the resource stays the same, with no log-out.

Changing the LLM gateway URL this way has a visible side effect. Nothing is deleted by the change, but conversations in every app, Outlook included, disappear from chat history until the URL changes back. Those hidden conversations still count toward the 50 each app keeps, so the oldest are deleted as new ones are saved.